**Q: Can I lower Claude's effort halfway through a chat on any model, or is that restricted?**

It is restricted. The feature is called per-message effort, and it is a beta capability of the Claude Messages API that works only on select models. You add a `role: "system"` message with empty `content` and put the new level in `output_config.effort`, leaving the request's top-level effort value unchanged:

```python
{"role": "system", "content": [], "output_config": {"effort": "low"}}
```

That Python snippet is one entry in the `messages` list. Check your platform as well as your model, because the supported list differs from one to another. The Claude API covers ten models, Claude Platform on AWS covers eight, and Microsoft Foundry (hosted on Azure) covers five. Requests also need the beta value `mid-conversation-output-config-2026-07-01`.